# Debugging diary: the health probe that printed nothing

**Morning.** Our failover helper uses programmatic tool calling on the Claude API: `claude-opus-5-6` writes Python that calls our tools from the code execution container (`code_execution_20260120` or later is required). Today's script was an early termination loop:

```python
endpoints = ["us-east", "eu-west", "apac"]
for endpoint in endpoints:
    status = await check_health({"endpoint": endpoint})
    if status == "healthy":
        print(f"Found healthy endpoint: {endpoint}")
        break
```

It should print the first healthy endpoint and skip whatever remains in the list. One run printed nothing.

**First theory.** All three endpoints were unhealthy, so `print` never ran. That fits an empty `stdout` and a `return_code` of 0, the only fields that our logger kept.

**Second look.** Our probe of `us-east` had hung, and we never sent a `tool_result`. A programmatic call waits only about 4 minutes. The platform's reference example of a timeout, which uses a database tool, is an ordinary `code_execution_tool_result` whose `code_execution_result` shows the same two values:

```json
{
  "type": "code_execution_result",
  "stdout": "",
  "stderr": "TimeoutError: Calling tool ['query_database'] timed out (no response after 270s).",
  "return_code": 0,
  "content": []
}
```

The error and the tool's name appear in `stderr` alone. A log of `stdout` and `return_code` cannot separate "nothing was healthy" from "the call timed out".

**Changes.** The logger now stores `stderr`. We also adopted the two recommended precautions. `check_health` enforces its own timeout during execution, and we are reviewing our longer operations to see which can be split into smaller chunks.